Product launches at a toy manufacturer come in waves, and each new toy line gets a dedicated Slack channel. Claude should follow different instructions in each one, so a coordinator currently sets them up one at a time and sometimes misses a channel.

The Claude Tag API takes that work away from people. Claude Tag is Claude working as a teammate in Slack, answering in the thread when someone mentions it in a channel. With the API, the manufacturer's own launch system can store each channel's instructions and later audit how the channels are configured.

Two conditions apply. The API is available only to Claude Enterprise organizations. It is also in beta, so every request carries the `experimental-claude-tag-2026-10-21` beta header, which the SDK and the `ant` CLI send automatically.